A rule in the JSON rule language of the Claude Cookbook guide "Content policy enforcement with Claude" carries an `id`, an `action` such as `block`, and a `when` condition made of `field`, `op` and `value`, for example `{"field": "ad_category", "op": "eq", "value": "gambling"}`. It can also have a `scope`, which decides whether the rule applies at all. Placement context keys, which describe where the content runs, go in `scope`. The rule below puts `state` in `when`, so the validator `validate_document` rejects it with `unknown field 'state'`.

```python
{
    "id": "bad3",
    "action": "block",
    "scope": {"field": "ad_category", "op": "eq", "value": "gambling"},
    "when": {"field": "state", "op": "eq", "value": "NJ"},
}
```